Reviewing a colleague's rollout plan, Ibrahim finds this configuration and a note saying the app will switch ports by itself whenever it has to fall back to HTTP:

```json
{
  "otlpEndpoint": "https://otel-collector.example.com:4317",
  "otlpProtocol": "grpc"
}
```

The note is mistaken. In the OpenTelemetry export of Claude Desktop on third-party (3P), protocol substitutions change the protocol only, not the endpoint. With `grpc` selected and `otlpEndpoint` set to the collector's OTLP/gRPC receiver (conventionally port 4317), any stream that exports over HTTP never reaches the collector.

The lost streams would include the app's own `claude-desktop` events, which always use `http/json`. Claude tab sessions would be lost on Windows, and on other platforms whenever the Claude Code engine is given an HTTP proxy. Ibrahim changes the plan to `http/protobuf` with the collector's OTLP/HTTP receiver, conventionally port 4318.